**The collapsed band in Claude Code**

A collapsed band hides everything that mods draw above the Claude Code prompt in the terminal. One dim row replaces it and names the expand keys as the user has them bound:

```text
▸ plugin panel hidden · ctrl+x ctrl+a or click to show
```

Those keys expand the band again, as does a click on the row in fullscreen rendering. Until it is expanded, nothing presses a button in it, and Ctrl+X then Tab skips it. If the band had keyboard focus at the moment of collapsing, the focus returns to the prompt.